**Order lookup versus invoice lookup: steering the choice**

Imagine a shop assistant on the Claude API with one tool for orders and one for invoices. If invoice questions keep reaching the order tool, rewrite both descriptions to spell out the situations that call for each, since explaining what a tool does is not enough to tell similar tools apart. This likely cause is called description ambiguity. If instead the invoice tool never runs, see whether another entry in the list shares its name, a problem known as a tool name collision.